It is time for Minh Smith to refresh the encryption key that protects a Claude Platform Workspace, and his plan is to make a brand-new key and point the Workspace at it. That plan will not work. The Workspace's `external_key_id`, which holds the ID of its customer-managed encryption key (CMEK) configuration and appears in the `BetaWorkspace` object of the Claude API's beta Create Workspace endpoint (`POST /v1/organizations/workspaces`), is write-once. After a key has been attached, it can neither be detached nor swapped for another. Rotation happens one layer down: Minh rotates the underlying key in his cloud KMS, the key management service of his cloud provider. The key material changes there while `external_key_id` keeps the same value, so the field on the Workspace needs no edit.